# Recipe cards: four data shapes, four `ant` commands

The `ant` CLI sends requests to the Claude API, and the form of your data determines how you hand it over: flags for scalars and short structures, standard input for nested or multiline bodies, and `@file` references for file contents in string or binary fields. Commands prefixed with `beta:` address beta resources.

**Short structure plus scalars.** This card starts a session on version 1 of an agent. The `--agent` value may be strict JSON or, as here, relaxed syntax with unquoted keys and optional string quotes.

```bash
ant beta:sessions create \
  --agent '{type: agent, id: agent_011CYm1BLqPXpQRk5khsSXrs, version: 1}' \
  --environment-id env_01595EKxaaTTGwwY3kyXdtbs \
  --title "CLI docs test session"
```

**An array.** Repeat the flag once per element. This works for `--tool` and for `--event`.

```bash
ant beta:agents create \
  --name "Research Agent" \
  --model '{id: claude-opus-5-6}' \
  --tool '{type: agent_toolset_20260401}' \
  --tool '{type: custom, name: search_docs, description: Search the documentation, input_schema: {type: object, properties: {query: {type: string}}}}'
```

**Multiline text.** A heredoc carries YAML with a `system: |` block. The quoted delimiter keeps variables in the body from being expanded.

```bash
ant beta:agents create <<'YAML'
name: Research Agent
model: claude-opus-5-6
system: |
  You are a research assistant. Cite sources for every claim.
tools:
  - type: agent_toolset_20260401
YAML
```

**Binary content.** Text extraction from a scanned PDF pairs a `document` block, whose `data` is a quoted `@` path, with a `text` block.

```bash
ant messages create \
  --model claude-opus-5-6 \
  --max-tokens 1024 \
  --message '{role: user, content: [
    {type: document, source: {type: base64, media_type: application/pdf, data: "@./scan.pdf"}},
    {type: text, text: "Extract the text from this scanned document."}
  ]}'
```